**`qualified_plugin_name` in Get Plugin Usage**

`qualified_plugin_name` is a field on rows returned by the Claude API's beta Get Plugin Usage endpoint, `GET /v1/organizations/analytics/plugins`. It combines the plugin name and the marketplace name, as in `serena@claude-plugins-official`. Its type is string or null, and it is null if the combined name isn't known. The separate `plugin_name` field holds the name of the plugin, and `plugin_id` currently repeats the `qualified_plugin_name` value.